# How to set up a Claude Code project from files instead of a repository

A project in Claude Code (Projects, in public beta on Pro, Max, Ultra, Team, and Enterprise plans) is one ongoing conversation in which Claude starts a thread for each task. It can work with no repository. Its cloud threads, which are cloud sessions, can research, write documents, and write and run code in their own sandbox.

1. Open the **New project** dialog at claude.ai/code or in the desktop app and add no repository.
2. Put your reference material in the dialog's **Context** field. If you skip this step, add the material later in the project's **Context** tab.
3. Split large uploads into batches. At claude.ai/code and in the desktop app, an upload can contain up to 1,000 files and 2 GB at a time, and a single file can be up to 480 MB.
4. Count your folders first. Uploaded folders and Google Drive folders share one limit of 10 per project. Single files don't count against it.
5. Expect gaps in uploaded folders, because hidden files and `node_modules` are left out.
6. Send tasks in the project conversation, then collect the files that threads deliver from the **Context** tab.

To update a file, upload it again. The project holds a copy, so editing the original on your computer changes nothing in the project. When you're asked about the existing name during the new upload, choose **Replace**.

If a later task turns out to need code from a repository, the cloud thread handling it can add that repository to itself.